Before moving a freight booking assistant from a hand-written Go loop to the SDK's automatic one, a developer lists two guards in the old code. One re-sends the request when a response stops with `pause_turn`, the stop reason returned when a server-side tool hits its iteration limit. The other refuses to book a truck from a tool call that ended halfway because the response ran into `max_tokens`, the output limit.

Neither guard has to be rebuilt. The Claude API Go SDK's tool runner (`BetaToolRunner`, in beta) resumes a `pause_turn` by itself, and it doesn't run a tool call that `max_tokens` cut off. The developer creates it with `client.Beta.Messages.NewToolRunner`, passing the tools and an `anthropic.BetaToolRunnerParams` value, and calls `RunToCompletion()`. The code that compared `StopReason` with `anthropic.StopReasonPauseTurn` can be deleted along with the old loop.